**Q: Planning question: my Claude API agent needs higher effort and one more tool later in a session. Which request should carry those changes?**

The cheapest moment Anthropic measured was the first request after the first compaction, the step where a long context gets summarized. In August 2026, an issue-triage agent on Claude Sonnet 5 with the 5-minute prompt cache started at low effort, then switched to the default effort and gained one tool. Both changes break the cache. Average cost per session at list prices:

- Both on the first request after the first compaction: $0.75 (five sessions).
- Both on the request that triggered the compaction: $0.92 (six sessions).
- Mid-session, at requests 12 and 17: $0.95 (five sessions).